Tomás runs product for a fitness-tracking app. After each release he describes the chart he wants, then waits for someone to build it and place it on the team dashboard. He wants Claude to make those changes instead of only reporting numbers.

The **Sign in to Amplitude as Claude** route of the Claude Tag Amplitude connector fits. Claude reaches Amplitude through Amplitude's hosted MCP server and works with charts, dashboards, cohorts, and experiments using MCP tools that can create and edit content as well as read it.

Claude acts with the signed-in user's roles and project access, so the route needs a dedicated Amplitude user to sign in as, not Tomás's own account. It connects only to the server for Amplitude's US data center, `https://mcp.amplitude.com/mcp`. The result is a connector Claude holds for the organization, not a personal claude.ai connector.